A team moving from a Claude Code gateway setup to Claude for Excel, PowerPoint, Word or Outlook will find the gateway credential in a different place. In Claude Code, the credential for an LLM gateway (such as LiteLLM, Portkey or Kong) lives in the operating system's keychain or in environment variables. The Office add-ins instead hold it in browser localStorage, within a sandboxed iframe.